A monitoring script at an online retailer crashes when it tries to loop over the organization's baseline Claude Code configuration, and Fatima, the site reliability engineer on call, sees that the value it received was empty.

The script reads `settings` from the `BetaClaudeCodeRBACGroupDefaultManagedSettings` object that `GET /v1/organizations/claude_code/managed_settings/rbac_group_default` returns. That field is a map holding the default Claude Code settings document, but it can also be `null`. This happens when no default settings are set, or when the document can no longer be read. Fatima's script needs a `null` check before iterating.

Retrying will not fix the second case, because an unreadable document stays `null` until it is replaced. The `updated_at` field shows which case applies: it is `null` only when none are set. This endpoint is in the beta Claude Code Managed Settings API, for Claude Enterprise organizations only.